To learn which files were added to a Claude project, an organization can read the Claude Compliance API feed at `GET /v1/compliance/activities`. Each upload entry gives the file as `claude_file_id` and the destination project as `claude_project_id`. An entry may also include `filename`, `purview_sensitivity_labels` (one of `Found`, `NotApplicable`, `Unreadable` or `NotChecked`) and `inference_hooks_not_checked_reason`, though any of these three can be missing or null. These entries have the type `claude_project_file_uploaded` and use the `ClaudeProjectFileUploaded` object.